**Q: Surely a failed request on the Claude API is cheap anyway, since the model has nothing to write. Why bother with a bail-out marker?**

A measured example says otherwise. The Claude Cookbook cost optimization demo from August 2026 sent a corrupted claim record to the notebook's default Opus model and asked for a detailed adjudication memo.

With no early exit, the call generated 2,890 output tokens and cost $0.1281. Its response opened by explaining that no claim facts had been provided.

The second call used a stop-sequence sentinel. Its system prompt told the model to emit `<CANNOT_REVIEW>` immediately on a malformed record, and that string was registered in `stop_sequences` so that generation would halt on it. This call generated 13 output tokens and cost $0.0564, which was 56% cheaper. Both calls used `max_tokens=4096`.